"Think thoroughly" is the kind of short, general instruction that often draws better reasoning from current Claude models (Claude 4.6 and later, plus Claude Haiku 4.5) than a numbered plan written by hand. The instruction sets an expectation of care and leaves the method to the model. It tends to win because Claude's reasoning frequently exceeds what a human would prescribe. The advantage is a tendency, since it holds often rather than on every prompt.